"Use of the project" is what delays automatic deletion of a project's idle chats and tasks in Claude Desktop on third-party (3P) 20.10192.0 or later. Examples include a message in one of its chats or tasks, opening one of them or the project's page, a change to the project's name, instructions, or folders, a file that the user adds or removes in the app, and a run of one of its scheduled tasks. Two things don't qualify: Code sessions, and changes that another program makes to the project's files.